`setPublisherModelConfig` is the request that completes turning on data sharing (Anthropic's access to prompts and responses) for Claude Opus 5.6 on Claude Models on Google Cloud (Google managed). Send one for `claude-opus-5-6` in each location you use, such as `global` or `us`, with these field values:

```text
publisherModelConfig.dataSharingEnabledProvider = ANTHROPIC
updateMask = dataSharingEnabledProvider
```

The `updateMask` field matters: if it is missing, the request replaces your other settings for the model, such as logging.